**Q: I've scrolled the whole settings sidebar in claude.ai twice and there's no Inference hooks item. Is it hidden somewhere?**

You won't find one, because the feature has no entry of its own in the settings nav. Go to **Organization settings**, open **Data and privacy**, and look for the **Inference hooks** section on that page.

Turn on **Allow for your organization** there first, since that switch is what unlocks the settings page. Then open the **Inference hooks** section, and the breadcrumb will read **Data and privacy / Inference hooks**. That page is where you connect the AI security server that returns allow or deny verdicts. The feature is limited to Claude Enterprise organizations, and configuring it takes the `organization:manage` permission that only the Owner and Primary owner roles hold.